`anthropic-skills:<name>` is the naming pattern that Claude Code 2.1.269 adopted for skills synced from claude.ai in cloud sessions. The pattern matches the one Claude Desktop uses. A skill's bare name, without the `anthropic-skills:` prefix, still works, on the condition that nothing else uses that name.